**Deadlines on subpoenas and data subject requests**

Replies to subpoenas and to data subject requests (DSRs) count as regulated responses, and a draft of either is always to come with a note of the deadline that applies and the regulatory requirements involved. For responses generally, Claude is to keep track of when they are due and offer calendar reminders. Both directions are set out in `/legal-response`, the skill in Anthropic's Legal Productivity Plugin that generates templated legal replies. The skill adds that subpoena responses almost always require individualized counsel review.